Claude Cowork had the most impact at Airtree on routine tasks with a narrow, explicit scope, such as meeting preparation, according to Jackie Vullinghs, a Partner at the venture capital firm. Vullinghs holds that the judgment, conviction and founder relationships defining great venture investing will always be human. In Vullinghs's view, the value of AI in a workflow like Airtree's "isn't replacing judgment; it's in protecting the time and space for it."